"Read both, total from one" is the rule that the cash-flow-snapshot skill in Anthropic's small-business plugin applies when two ledgers are connected. Claude is told to ask which ledger is the source of record and to name it in the output. Every total, meaning opening balance, accounts receivable and accounts payable, is taken from that ledger. The other ledger is read only for detail that it uniquely holds, and the same figure is never summed across the two.